A technical writer must brief her team on Anthropic's hosted agent platform in five minutes. She asks which building blocks everyone should learn before anything else.

Anthropic's "Ship Your First Managed Agent" workshop names four core Claude Managed Agents resources: agents, environments, sessions and events. All four appear in Part 1, which starts with this Claude Code prompt:

```
get the agent online
```

Claude Code then fills in eight functions, among them an environment, the agent, a session and the event stream loop. The rest cover the uploaded log, a skill, the custom tool handlers and session delete. In the dashboard, the user clicks **+** for a new session and asks the agent a question, and the cloud agent's calls to functions on the laptop travel over the event stream.